An engineering lead at a publishing company has an AI task that won't finish in a single short exchange. It needs to keep going through most of a working day, and he would like AWS to be the company running it. Claude Managed Agents for Amazon Bedrock addresses this case. Anthropic announced it at AWS re:Invent, saying it lets teams build and run agents that can work for hours at a time.

The division of roles matters for his plan. His team builds the agent, while AWS operates the service and processes the data. He should also note its status: at the time of the announcement, Claude Managed Agents for Amazon Bedrock was in public preview. Anthropic's stated way to get started is to contact an AWS or Anthropic account team.